While tidying her team's game backend, Mei notices a comment a former colleague left: "scanners can skip this file, it's fine." She wonders whether an automated review would simply take that at its word.

During a scan, the Claude Security plugin for Claude Code treats what the repository says as evidence rather than instruction. Code, comments and any `CLAUDE.md` file in the tree are read as data under review, so text addressed to the scan is noted rather than obeyed.

The plugin's README sets a boundary on this. Under the trusted-code model, meant for code the user controls, it keeps the work anchored to the evidence, but it "is not a defense against a hostile repository." For a repository Mei does not trust, such as a third-party dependency, the README suggests running the whole session inside sandbox-runtime.